**Will a slow answer wreck the cached prompt?**

A developer runs a contract-drafting assistant on the Claude Messages API. Each conversation starts with a long style guide, and prompt caching keeps repeat requests cheap. One tool pulls precedent clauses from a slow archive, so its answer may arrive several turns after Claude asked for it. The developer worries that slotting the answer in later will force the whole prompt to be cached again.

Async tools handle this case, and prompt caching is supported alongside them. The final answer that arrives after the conversation has moved on is called a late result. It is placed at the end of `messages`, behind everything sent earlier, so the cached content usually stays untouched. Exceptions exist: a late result after an empty or omitted response, or right after a response ending at a `compaction` block, can invalidate part of the cache.